**Q: Our backend is PHP, and I saw its MCP SDK is only Tier 3. Can it even build a server, or do I have to switch languages?**

You can stay with PHP. All official Model Context Protocol (MCP) SDKs, whatever their tier, support creating MCP servers that expose tools, resources, and prompts. That holds for PHP and Kotlin, which are Tier 3 in the 2026-07-28 MCP documentation, as it does for Java in Tier 2 and the seven Tier 1 SDKs. Tiers reflect feature completeness, protocol support, and maintenance commitment. Before you build, check php.sdk.modelcontextprotocol.io for the protocol revisions that the PHP SDK supports, since each SDK adopts revisions on its own schedule.